The binder-gauntlet dossier template, from Anthropic's skill for de novo miniprotein binder design, calls for controls to go through the identical protocol used on the designs and to be reported with their numbers. Four kinds are listed: one or more positive controls, scrambles, an unrelated folded protein, and a decoy target. Each positive control is given with its name and provenance, for example "chain B of PDB xxxx".